The month-end-prep skill in Anthropic's Small Business plugin says of its duplicate check that "The 5-day window is a filter, not a guarantee." According to the skill, the window catches a charge keyed twice and keeps recurring weekly bills from flooding the owner's list, yet a real double payment made three weeks apart slips through. Claude is therefore told to report the scope of the scan, in words such as "repeats within 5 days". When the owner is suspicious about a particular vendor, Claude is to widen the window for that vendor instead of calling it clean.